**Q: I share one error enum between Claude's code execution results and the bash ones, since I figured they were identical. Now `output_file_too_large` fails validation. What did I miss?**

The bash error has a fifth value. In the beta Claude Messages API (`POST /v1/messages`), a `bash_code_execution_tool_result_error` object, found in the `content` of a `bash_code_execution_tool_result` block, has an `error_code` of `invalid_tool_input`, `unavailable`, `too_many_requests`, `execution_time_exceeded` or `output_file_too_large`. The first four match the codes of `code_execution_tool_result_error`; the last one isn't in that set. Give the bash error its own enum with all five values.

```json
{"type": "bash_code_execution_tool_result_error", "error_code": "output_file_too_large"}
```